**Identifying Default Workspace keys in the Claude Admin API**

Picking out the API keys that belong to the Default Workspace takes two steps on Claude API version `2026-10-21`. First, call List Workspaces with `include_default=true` and note the ID of the workspace whose name is `"Default"`. Second, match each key's `scope.workspace_id` against that ID. This replaces the check for a `null` `workspace_id` used on `2023-06-01`, a value that default-workspace keys shared with organization-scoped keys.